# Review comments on a Claude Tag connector plan

A colleague drafted five custom connectors, the kind Claude Tag uses for HTTP APIs outside its **Add a connector** list. The reviewer's notes follow each proposal.

**Proposal 1: CRM API, using my own login.**
Replace it. A custom connector takes a service-account credential (an API key, token, or OAuth client), not a personal login. The plan also needs the API host, in the form `api.example.com`, and the header or flow the API expects. The CRM's API authentication docs will settle the credential type.

**Proposal 2: GitHub repositories, Bearer type with a token.**
Drop this one. Repository access for Claude Tag goes through the Claude GitHub App rather than a custom connector credential.

**Proposal 3: DocuSign, OAuth 2.0 client credentials.**
Change the type to **OAuth 2.0 JWT bearer**, which is for APIs like DocuSign that accept a JWT signed with your private key in exchange for an access token. Client credentials is for machine-to-machine OAuth with a client ID and secret.

**Proposal 4: a vendor's OAuth API, MCP Connector type.**
This vendor is neither a provider in the picker nor a remote MCP connector our organization has added on claude.ai, and **MCP Connector** can't connect other OAuth APIs. Where the type does apply, an admin signs in once and the agent acts as that account; a remote MCP connector can be sent fixed headers instead.

**Proposal 5: `api.atlassian.com`, Path prefixes empty.**
Fill it in. **Path prefixes** restricts the credential to specific URL paths under the host, and although it is usually optional, this host requires it. Note that under the MCP Connector type the field shows only when the provider doesn't fix its own hosts and paths.